Five routes manage projects in the Canopy app's API. A POST to `/projects` creates one (`createProject`), and a GET there lists them with pagination (`listProjects`). At `/projects/:id`, GET reads a project (`getProject`), PUT changes it with an `UpdateProjectSchema` body (`updateProject`) and DELETE removes it (`deleteProject`).

```typescript
listProjects: { method: 'GET', path: '/projects', query: PaginationSchema, response: z.array(ProjectSchema) },
updateProject: { method: 'PUT', path: '/projects/:id', body: UpdateProjectSchema, response: ProjectSchema },
```

These definitions belong to the `endpoints` object in `shared/src/endpoints.ts`, written out in the Canopy build plan of the archived anthropics/riv2025-long-horizon-coding-agent-demo repository.